Before promising a customer a particular Claude model with safety data kept in your bucket or theirs, check the model ID. Among 5-series IDs, the supported ones are `claude-fable-5`, `claude-fable-5-1`, `claude-fable-5-2`, `claude-opus-5`, `claude-opus-5-5`, `claude-opus-5-6`, `claude-sonnet-5`, `claude-sonnet-5-5`, `claude-sonnet-5-6` and `claude-haiku-5-5`. Among 4-series IDs, they are `claude-opus-4-5-20251101`, `claude-opus-4-6`, `claude-opus-4-7`, `claude-opus-4-8`, `claude-sonnet-4-6` and `claude-haiku-4-5-20251001`. Together these are the supported models for offering Enterprise Frontier Safeguards (EFS) to customers, which is in beta.